Birdwatchers open a field-identification app in bursts: several quick questions, a long quiet walk, then more questions. The developer wants the large species guide kept for longer than the chat that follows it and wonders whether lifetimes can be mixed.

They can on the Claude API, provided the cache TTLs (how long each prompt cache entry lives) run longest first. Every 1-hour entry has to appear before any 5-minute entry. A 1-hour explicit marker on the guide, followed by a 5-minute automatic tail from the top-level field, is allowed:

```json
{
  "cache_control": {"type": "ephemeral"},
  "system": [
    {"type": "text", "text": "<species guide>", "cache_control": {"type": "ephemeral", "ttl": "1h"}}
  ]
}
```

Swapping the lifetimes breaks the rule. With `ttl: "1h"` only on the top-level field, a 1-hour automatic entry would land after a 5-minute marker. The top-level field needs a model and platform that support automatic caching.